How far a setting reaches determines who gets a record of its change. In the Compliance API Activity Feed, each linked organization covered by a changed security setting is given a copy of the activity, except an organization whose own settings page was used for the change, which has the original entry instead. A handler reading that organization's feed therefore sees the original, while the other affected organizations see copies. Four types behave this way for activity from December 2026 on: `org_sso_toggled`, `org_domain_sso_enforcement_updated`, `org_connector_domain_guard_updated`, and `org_compliance_api_settings_updated`.